Recipe developers at a wholesale bakery can't get past sign-in on claude.ai, even though IT has already permitted connections to every address Anthropic lists for reaching its services. For now they use their phones as a workaround.

Those inbound addresses (the ones your network connects to in order to reach Anthropic) don't cover everything. Claude Console and claude.ai both load resources from other hosts as well. Sign-in is one case: it loads a browser check from hCaptcha, and it can fail when the network blocks that check. To let the check load, allow these hosts alongside Anthropic's addresses:

```text
hcaptcha.com
*.hcaptcha.com
```

hCaptcha is one example of such an outside host, so a developer at the bakery who opens Claude Console from the same restricted network should expect the same dependency on hosts beyond Anthropic's IP ranges.